`bundles.domains.delete` in the Anthropic Python SDK takes two identifiers: the domain entry's `apr_` ID as the first argument and the Bundle's `capp_` ID as `bundle_id`. It removes that entry, a Claude Tag rule that allows or blocks Claude's requests to named hosts, and the result exposes `bundle_domain_id`. Removing an entry can widen Claude's network access. The method belongs to the Claude Tag API, a beta open to Claude Enterprise organizations only.

```python
client = anthropic.Anthropic()

deleted = client.beta.organization.claude_tag.bundles.domains.delete(
    "apr_01Tk7mWb4XcQ9dF2yLs8Vn3e",
    bundle_id="capp_011CZkZjLP1cWxj5EtMmdgbq",
)

print(deleted.bundle_domain_id)
```